A junior developer at a logistics company tests his new document search and gets back rows of decimals. The matching seems to run, yet he can't tell which passage was found and has nothing to build an answer from.

He saved the embeddings without any way back to their text. An embedding is just an array of numbers with no direct meaning to humans. In retrieval-augmented generation (RAG), the actual text behind the most similar embeddings is needed both to understand what was found and to use it in generating responses. The Claude Academy course "Claude with Google Cloud's Vertex AI" handles this in Python by saving each chunk of text beside its embedding in the course's custom `VectorIndex` store:

```python
store = VectorIndex()

for embedding, chunk in zip(embeddings, chunks):
    store.add_vector(embedding, {"content": chunk})
```

Each search result then carries its passage in `doc["content"]`.